Dispatchers at a courier company chat with an agent that looks up parcels and reroutes vans. It relies on the tool runner in the Anthropic Java SDK, the helper that executes the tools Claude calls. Dispatchers want to see text as it is produced, and the developer fears that streaming means writing the tool loop by hand.

The runner can stream. `toolRunner.streaming()` yields one `StreamResponse` for each turn, and it still runs the tools, so a conversation with several tool rounds produces several streams to read.

One caution applies. A call whose input is invalid JSON is executed anyway, though a call cut off by `max_tokens` is skipped. The reroute tool must therefore check its own input before it redirects a van.